`param.NullStruct[T]()` produces a JSON `null` for a request field whose type is a struct `T` in the Anthropic Go SDK. Its counterpart, `param.Null[T]()`, does the same for a `param.Opt[T]` field, the type that most optional primitives use. The field's type decides which helper applies. Either way, `param.IsNull` returns true for the field afterward, as with these illustrative fields:

```go
p.Point = param.NullStruct[Point]() // struct field
p.Name = param.Null[string]()       // param.Opt[string] field

param.IsNull(p.Point) // true
param.IsNull(p.Name)  // true
```